The `search-discovery` skill of the shopping agent in Anthropic's `anthropics/commerce-agents` repository suggests a mix of picks when the item is for someone else. Its wording is: "Where a spread helps, include one dependable pick, one meant to delight, and one that costs less." The instruction is conditional, so it applies to shortlists for another person only in cases where such a spread is useful.